**Decision guide: which early module of "Building with the Claude API" answers your question?**

The first five modules of the Claude Academy course "Building with the Claude API" address different needs. Match your situation to one of them.

*You have never called the Claude API.* Begin with "Accessing Claude with the API". It teaches getting an API key and making a request, then multi-turn conversations, system prompts, temperature, response streaming and structured data.

*You have a prompt and want to measure how well it works.* Go to "Prompt evaluation". Its lessons walk through a typical eval (evaluation) workflow, generating test datasets and running the eval, and they cover two ways of scoring results: model-based grading and code-based grading.

*You want to write a better prompt.* "Prompt engineering techniques" teaches four techniques: being clear and direct, being specific, structuring with XML tags, and providing examples.

*Your application needs Claude to use tools.* "Tool use with Claude" covers tool functions, tool schemas, handling message blocks and sending tool results. Later lessons take up multi-turn conversations with tools, using multiple tools and fine-grained tool calling. The text edit tool and the web search tool each have a lesson of their own.

*Your project depends on retrieval.* Choose "RAG and Agentic Search", where RAG stands for retrieval augmented generation. After introducing the idea, it teaches text chunking strategies, text embeddings, the full RAG flow and its implementation, BM25 lexical search, and a multi-index RAG pipeline.